**Finding which eval cases moved between variants**

*The averages on my Claude API hillclimb page went up, but I can't tell which cases improved and which regressed. What view shows that?*

Below the variants table on your custom results page (the one you build in addition to `report.html`), add a table with one row per eval case. Each row puts every variant's score side by side and marks the rises and falls, so a regression hidden by a better average becomes visible. For navigation, either make the table sortable or group the rows by `tags[0]`, each case's first tag, and print a mean for every group. Per-case scores come from `trajectory/scores.tsv`, which the report builder writes.